**Remote Control sessions and their folder**

Remote Control sessions in Claude Code keep the folder they were started in, as of version 2.1.321. The changelog lists this as a change in behavior: a connected client can no longer move a session to another folder. Whatever folder a session began in is therefore the folder it stays in while clients are connected to it.